**Self-check quiz: calling and parsing the Security posture endpoint**

These questions cover the Compliance API endpoint that returns an organization's current Security posture results, its evaluated security controls.

**1. How many requests does it take to read three organizations?**
Three. Each `GET` to `/v1/compliance/organizations/{organization_id}/security_posture` reads one organization, and since the response is unpaginated, no follow-up page requests are needed.

**2. A Compliance Access Key covers the organization and holds `read:org_audit` but not `read:compliance_org_data`. Does it qualify?**
Yes. The key, sent as `x-api-key`, must cover the organization and hold one of those two scopes.

**3. A request carries a valid `x-api-key` and no other header. What comes back?**
A 400, because `anthropic-version` is mandatory. Adding a header such as `anthropic-version: 2026-10-21` supplies it.

**4. Should a parser check whether the `desired_state` key exists on a control?**
There is no need. Fields are never dropped from this response. An empty one is present with the value `null`, so the useful test is for `null`.

**5. Why is sorting `attested_at` values as strings unsafe?**
Times in this response come with no fractional digits or with six. Parse them and compare them as times.

**6. A control has `status` `not_evaluated` and `attestation` `null`. Can a report say that no one attested to it?**
No. An attestation is a person's recorded statement about a control, and the response does not show all of them. The field is `null` for as long as `status` is `not_evaluated`, `not_applicable`, or `descriptive`, and it can be `null` in other cases too.